`BetaManagedAgentsAgentParams` is the typed way for a Claude Managed Agents session to refer to its agent in the Anthropic Java SDK's beta namespace. Its builder accepts an `id` and a `version`, so the session references a specific version of an agent that already exists. The built object goes to `.agent(...)` on `SessionCreateParams.builder()`, alongside `.environmentId(...)` and `.asyncTools(...)`.

```java
var session = client.beta().sessions().create(SessionCreateParams.builder()
    .agent(BetaManagedAgentsAgentParams.builder()
        .id(agent.id())
        .version(agent.version())
        .build())
    .environmentId(environment.id())
    .asyncTools(BetaManagedAgentsSessionAsyncToolsEnabledParams.builder().build())
    .build());
```